**Q: Can I create my Bedrock memory store now and switch where it keeps its data later?**

No. For Managed Agents memory stores in the Claude API beta on Amazon Bedrock, the `backend` parameter sets where the store's memories are kept, and it can't be changed after the store is created.

The parameter is optional on `POST /anthropic/v1/memory_stores`. Leaving it out and passing `null` both mean `{"type": "managed"}`, so these three request bodies give the same backend:

```json
{"name": "User Preferences"}
```

```json
{"name": "User Preferences", "backend": null}
```

```json
{"name": "User Preferences", "backend": {"type": "managed"}}
```

The memory store object in the response has its own `backend` field reporting where the memories are kept, and that value never changes.